"Authentication Fails with Error Code" is the part of the Zoom plugin's troubleshooting checklist that applies when `onAuthenticationReturn()` fires with a non-success code in a Zoom Meeting SDK for Windows app. It lists five checks. The JWT has three parts separated by dots, it was generated within the last hour, and it was made with the app's SDK Key and Secret. The system clock is accurate, since JWT validation is time-sensitive. No firewall blocks `*.zoom.us` or `*.zoomgov.com`. The plugin is in Anthropic's knowledge-work-plugins repository.